**Reading, changing or removing one vault credential**

To read, change or remove one existing credential in the beta Claude API for vaults, a client needs both the vault's ID and the credential's ID. The URL stays the same for all three tasks, and the HTTP method selects the operation. Retrieve a Credential uses `GET`, Update a Credential uses `POST`, and Delete a Credential uses `DELETE`. The shared path is:

```
/v1/vaults/{vault_id}/credentials/{credential_id}
```